The Control Chrome extension for Claude relies on Chrome's AppleScript API. That API, or application programming interface, is the means by which the extension controls the Google Chrome browser programmatically. Control Chrome appears in the Claude plugin marketplace, and it lets Claude manage tabs, navigate, read page content and automate the browser.